When progress notifications for a Model Context Protocol (MCP) request go quiet, two explanations look identical to the client: the server is busy with expensive work, or the request has been lost. Retrying at the transport level does not settle the question, since it only shows that the connection is up. SEP-1686, created 2025-10-20 and preserved as a historical design record, gave this missing view of in-progress execution state as a reason to introduce tasks instead of relying on transport-layer solutions alone.